**Start path fails, Zoom Meeting SDK, macOS. Which token do I check?**

Check the host token, which goes by the name `ZAK`. The macOS troubleshooting guide in the Zoom plugin for Claude, a plugin for planning, building and debugging Zoom integrations, says to validate `ZAK` for the start path. That check belongs to the guide's category of join/start flow errors and is the only one there that the guide ties specifically to starting. The same category also calls for validating the signature's freshness and role and for confirming the meeting identifier and passcode mapping, so run those checks alongside the token check.